The Claude Opus family has three models listed for classifier refusals in the Messages API, and their platform coverage is uneven. A classifier refusal is a response with `stop_reason` set to `refusal`, produced when a safety check declines the request. Claude Opus 5.5 and Claude Opus 5 are on the list of every platform. Claude Opus 5.6 has two gaps, Amazon Bedrock and Microsoft Foundry (hosted on Azure), and appears on the rest, Amazon Bedrock (bedrock-runtime) included.